To undo an animator's temporary boost, a toy company's script writes the team's standard Claude budget back as her personal cap. This workaround leaves her with a fixed personal number rather than the team default.

Removing the override is the cleaner step in the Claude Enterprise Spend Limits API. `DELETE /v1/organizations/spend_limits/{spend_limit_id}` deletes a per-user override by its spend limit ID, such as the `id` returned when it was set. She then falls back to any seat-tier, group, or organization default that she inherits. In the Python SDK:

```python
client = anthropic.Anthropic()

deleted_spend_limit = client.beta.organization.spend_limits.delete(
    "spl_01RsTuVwXyZaBcDeFgHiJk"
)
```

The argument is the limit's ID, not the user's. Seat-tier, group, and organization-level rows cannot be deleted this way. An Enterprise Admin API key with `write:spend_limits` is required, and Claude Console organizations have no access.